# Rollout questions and answers for Claude Tag federated agent access

Federated agent access connects Claude in Slack channels to gateways, AWS roles, Google Cloud identities, and authorization servers. It requires an Anthropic-hosted environment.

**Can I get a sample token to try against my system?**
No. There is no way to request a test token for yourself. If you run a gateway, the connection check in the console is the one way to make Anthropic send it a token ahead of Claude's own requests. For a full end-to-end test, use the Verify step for the connection type you set up.

**My token endpoint URL redirects to another address. Will that work?**
It won't, because the token exchange with an authorization server doesn't follow redirects. The exchange is a form-encoded `POST`, and it must finish within about 10 seconds (current behavior, may change). Register an address that answers directly.

**I removed an authorization server. Why is its address still showing?**
The server's audience address stays in the **Gateways** table after removal, and it keeps occupying one of the 5 places for registered addresses until you remove it there. Note also that one registered address can't be both a gateway and an authorization server.

**Do my bucket's object names need a review?**
Look for repeated slashes in any S3 or Cloud Storage objects that Claude will handle. Agent Proxy, which applies the connection's credential to cloud requests, turns both `reports//may.csv` and `reports/./may.csv` in a request's path into `reports/may.csv`. A read, overwrite, or delete can then hit `reports/may.csv` rather than the object Claude named.